**Q: What does "SaaS-card kit" mean in the frontend-design skill?**

It is the name for one of the five traits that the frontend-design skill in anthropics/claude-plugins-official says AI-generated design clusters around. The kit has four parts. Content is chopped into identical rounded cards. One border-radius is applied to everything regardless of hierarchy. The same soft grey shadow, `rgba(0,0,0,.1)`, sits under each card. Gradient washes are used as decoration. The skill grants that this look, like the other four traits, is legitimate for some briefs, but it classes the kit as a default rather than a choice.